**Q: So if I don't feel like digging up a Facebook page ID for QuickDesign, Claude should drop that brand and carry on with the rest, yes?**

Yes. Asking you for the numeric Facebook page ID is the last of the resolution steps that the QuickDesign skill gives Claude for adding a missing brand to Spy Brands, QuickDesign's competitor ad library. If you don't know how to look the ID up, or simply don't want to, the skill tells Claude to fall back to skipping and not to loop. Claude should tell you that the brand can't be added in this turn. It then continues with whichever parts of your original task don't depend on that brand.